**Pull request: add `scripts/smoke-session.sh`**

*Summary.* This adds a smoke test that starts a Claude Managed Agents session with the `ant` CLI's beta session commands, sends one message, and lists the session's events.

```sh
AGENT_ID=$(jq -r '.resources["./agents/summarizer.md"].id' claude-lock.json)
ENV_ID=$(jq -r '.resources["./environments/cloud.yaml"].id' claude-lock.json)
SID=$(ant beta:sessions create --agent "$AGENT_ID" --environment-id "$ENV_ID" --title "Task" --transform id -r)
ant beta:sessions:events send --session-id "$SID" \
  --event '{type: user.message, content: [{type: text, text: "Summarize X"}]}'
ant beta:sessions:events list --session-id "$SID" --transform 'content.0.text' -r --format json
```

*Why no IDs are hard-coded.* The agent and environment are provisioned by `ant apply`, which syncs resource files to the API and stores the resulting IDs in the `resources` object of `claude-lock.json`. Each key matches the file's path as printed in the apply plan. Had we provisioned with one-off commands (`ant beta:agents create <<'YAML'`, then `ant beta:agents update --agent-id ... --version N`), we would be tracking those IDs ourselves.

*Why `connect` is not used.* `ant beta:sessions connect` attaches a person's terminal to a session, and its terminal view needs an interactive terminal, which a CI shell lacks. Only its `--web` form runs without one, and that form serves a browser viewer. Scripts are meant to use `ant beta:sessions:events send` and `ant beta:sessions:events stream`.

*Known limitation.* The script does not watch the session live. A follow-up will add `ant beta:sessions:events stream --session-id "$SID"`. That command delivers only events emitted after the stream opens, so it has to start ahead of the `send` line, with a moment to connect, or early events are lost.